Rollback and A/B testing are two abilities that agent versioning provides in Claude Managed Agents (beta). An agent is a persisted config, and every update that changes it adds an immutable version. If a change causes a regression, the developer can roll back. To compare two versions side by side, sessions can be started against each one with the `{type: "agent", id, version}` reference. Code that calls `agents.create()` for a fresh agent on each run gives up both abilities.